A game studio has one internal root that signs certificates for its build servers, its VPN and its asset store. To save effort, a developer proposes reusing it for the connection that lets Claude reach the studio's bug tracker.

Claude Enterprise MCP tunnels have two rules that decide this. The type rule says that the certificate authority (CA) must be a private, self-signed root. The use rule says that it must be dedicated to the tunnel. The studio's root may well be private and self-signed, but it serves three other systems, so it fails the second rule.

The developer should create a new private, self-signed root and use it only for the tunnel. For a new CA, the key to use is ECDSA P-384. Neither an intermediate CA nor a publicly trusted root works as a substitute, since both miss the type requirement.